Every few days, a bike-share support bot loses track of a conversation. The cause is always in the hand-written code between Claude and the station-availability function: a result that was never sent back, or a message left out of the history. The team lists the jobs this code does and looks for something that does them all.

Anthropic's SDKs include a beta tool runner that automates four jobs:

- It runs a tool when Claude calls it.
- It handles the request/response cycle with the API.
- It manages conversation state.
- It provides type safety and validation.

The team defines its availability function with the SDK helpers, passes it to the runner with the model and messages, and deletes its own loop. In Python the entry point is `client.beta.messages.tool_runner`, and in TypeScript it is `client.beta.messages.toolRunner`. Projects that need human approval, custom logging, or conditional execution should use the manual loop.